A chief financial officer at an electronics retailer is reviewing a request to expand the company's AI spending. The proposal lists how many employees logged in, but she wants to know whether the money is paying off in ways the business recognizes.

Anthropic's Enterprise AI Transformation Guide for Retail says executive leadership should assess the return on investment (ROI) of AI in retail-specific terms. It names four of them: conversion rates, customer lifetime value, inventory efficiency and operational cost reduction. The guide lists assessing ROI this way as part of the strategic decision-making that executive training should focus on. She can send the proposal back and ask its authors to report results against those four measures.